**Endpoint security software and Claude Desktop on 3P**

Endpoint security software on a device can block chats, tasks, and Code sessions in Claude Desktop on third-party (3P), the standard Claude Desktop app plus a managed configuration for third-party inference mode. A task is a session in which Claude works with files and tools on the user's device. This block is one of six installation and setup symptoms with a troubleshooting guide, and its entry is titled "Endpoint security software blocks chats, tasks, and Code sessions."